**Tavily in the Claude marketplace**

Tavily is a connector listed in the Claude marketplace at claude.com/marketplace/plugins/tavily-connector. Its purpose is to give Claude real-time web access, and its tagline is "Connect your AI agents to the web." The listing page carries an "Add to Claude" link.

The listing describes Tavily as "One API for search, extraction, and research." It also claims that Tavily is built for the accuracy, speed, and security that production agents require. That statement about qualities is the listing's own claim about the product.

The connector provides five tools:

- `tavily_search`
- `tavily_extract`
- `tavily_crawl`
- `tavily_map`
- `tavily_research`

All five identifiers begin with the prefix `tavily_`, are written in lowercase, and end in a single word. Three of those words line up with the three activities in the one-API description: `tavily_search` with search, `tavily_extract` with extraction, and `tavily_research` with research. The remaining two, `tavily_crawl` and `tavily_map`, appear in the tool list although crawling and mapping are not named in that short description. A reader who remembered only the phrase "search, extraction, and research" would therefore count three tools, while the Tavily connector for Claude actually has five.